**`claude --version` before creating a mod**

Run in your shell, `claude --version` shows which Claude Code version you have:

```bash
claude --version
```

Check it before you create a mod, which is a Claude Code plugin whose JavaScript or TypeScript entry file has functions that run when events happen. Creating mods calls for v2.1.287 or later, whether you ask Claude to write the mod or write the files yourself.